**Troubleshooting: "I can't find the lesson I need" in Building with the Claude API**

Some topics in the Claude Academy course "Building with the Claude API" sit under module titles that do not name them. These entries point to the right place.

*Streaming, temperature or structured data are missing from "Features of Claude".*
They belong to the first module, "Accessing Claude with the API". That module also holds accessing the API, getting an API key, making a request, multi-turn conversations and system prompts.

*No module is named after PDFs, images or caching.*
Look in "Features of Claude". PDF support and image support are there, beside extended thinking, citations, prompt caching with its rules, and code execution with the Files API.

*Embeddings and keyword-style search seem absent.*
Text embeddings and BM25 lexical search are lessons in "RAG and Agentic Search", where RAG means Retrieval Augmented Generation. The same module covers text chunking strategies, explains the full RAG flow, implements it, and ends with a multi-index RAG pipeline.

*Claude Code installation help is hard to spot in an API course.*
"Claude Code setup" is in the module "Anthropic apps - Claude Code and computer use". Its other lessons are "Anthropic apps", "Claude Code in action" and "Enhancements with MCP servers", with MCP standing for Model Context Protocol.

*The RAG module and the Anthropic apps module show no quiz.*
Nothing is missing. The course lists no quiz for either of those two modules.